Looking across usability testing projects and analyzing their results from a Claude chat draws on twelve tools: `channel_breakdown`, `cross_project_comparison`, `flag_result`, `generate_chart`, `get_question`, `insight_video_metadata`, `list_projects`, `project_estimated_duration`, `project_overview`, `project_stats`, `question_breakdown` and `recent_responses`. They are among the tools listed in the Claude marketplace for the plugin that runs AI-powered usability tests on live apps, prototypes and designs, TheySaid.